**Lookup guide: which Zoom Phone skill document to open**

A developer working with the Zoom Phone skill of the partner-built Zoom plugin for Claude (GitHub repository anthropics/knowledge-work-plugins) can use the skill's source map to find the right file. The source map is a reference document that pairs each topic with the skill documents covering it.

| The question is about | Open |
|---|---|
| Setting up an app and OAuth | `SKILL.md` and `environment-variables.md` |
| Smart Embed lifecycle and events | `examples/smart-embed-postmessage-bridge.md` and `references/smart-embed-event-contract.md` |
| The call handling admin API | `references/call-handling-patterns.md` |
| The API and webhook migration timeline | `references/deprecations-and-migrations.md` |
| CRM sample validation | `references/crm-sample-validation.md` |

For example, someone checking the timeline for a webhook migration would go to `references/deprecations-and-migrations.md`, and someone handling Smart Embed events has both an example file and an event contract reference to consult.

**Checking whether a Zoom page was covered.** The source map names 12 Zoom Phone documentation pages that were processed. Their subjects are getting started, creating an app, a first app, integrating with Zoom Phone, call data, call handling, outbound calls, outbound SMS, Smart Embed, the Smart Embed guide, migration and webhook migration.

**Knowing the limits of the crawl.** Those pages were gathered by crawling Zoom's developer documentation for Phone at `https://developers.zoom.us/docs/phone/`. Depth and concurrency were both set to `10` in the crawl configuration. Android was left out of the crawl, which matters to anyone bringing an Android question to the skill.